# Troubleshooting Browser Use in Claude Cowork (Team and Enterprise Plans)

Claude Cowork can browse with the built-in browser in the Claude Desktop app or with the Claude in Chrome extension. When an organization enables both, each user's **Preferred browser** toggle in Settings > Cowork decides which one Claude uses.

**The Built-in browser setting isn't in Organization settings.**
The feature rolls out gradually, and the setting may not show up until the rollout reaches your organization.

**An Enterprise owner turned the built-in browser on, but users haven't noticed.**
Enterprise users get no automatic notification when it is turned on. Consider announcing it through internal channels.

**A web or mobile session isn't using the built-in browser.**
The Preferred browser setting covers web and mobile sessions too. Such a session uses the built-in browser when it is the user's preference and the desktop app is open and online. The built-in browser works in the desktop app on macOS, Windows, and Linux (beta).

**A web or mobile session can't reach Claude in Chrome.**
With Claude in Chrome preferred, the session uses the extension, and it must be connected to a desktop. The app itself doesn't have to be open.

**Claude switched browsers without asking.**
This is expected when the request was for a browser generally and the preferred one was unavailable. Claude reports that the preferred browser is offline and carries on with the other.

**Claude stopped to ask about a different browser.**
The request named a specific browser that was unavailable. In that case Claude says so and asks before using the other one.